Platform availability for preserved thinking is listed as stable in every place it is offered. The feature determines whether a supported Claude model can use a thinking block returned from an earlier turn, and it is available on:

- the Claude API
- Amazon Bedrock
- Amazon Bedrock (bedrock-runtime)
- Claude Platform on AWS
- Claude Models on Google Cloud (Anthropic managed)
- Claude Models on Google Cloud (Google managed)
- Microsoft Foundry